Felix tries to disable two plugins in a Claude Code settings file. He guesses the names from folder labels and memory, and neither entry has any effect.

The `<name>` in a plugin id `<name>@<origin>` comes from a different place depending on the origin. For a plugin installed from a marketplace, it is the entry name in `marketplace.json`. For an `@inline` plugin, loaded for one session through something like `--plugin-dir`, it is the `name` in the plugin's manifest. An `@skills-dir` plugin, saved under `~/.claude/skills/` or a project's `.claude/skills/`, also uses the manifest's `name`.

A marketplace plugin's entry name and manifest name can differ, so copying the manifest `name` there may produce the wrong key. Felix should run `claude plugin list --json`, which prints the ids, and paste them exactly into his settings.